**Reference: comparing the tool families of the Contentsquare plugin for Claude**

The Claude marketplace listing for the Contentsquare plugin names 21 tools. Sorting them by the verb that opens each name shows how the set is divided.

| Family | Count | Tools |
|---|---|---|
| compute | 6 | `computeSiteMetrics`, `computeFunnel`, `computeImpact`, `computeJourney`, `computePageComparison`, `computePageGroupMetrics` |
| getTop (errors, pages, page groups) | 5 | names beginning `getTopErrors`, `getTopPages` or `getTopPageGroups` |
| recommend | 4 | `recommendMappings`, `recommendGoals`, `recommendPageGroups`, `recommendSegments` |
| search | 3 | `searchMappings`, `searchGoals`, `searchSegments` |
| others | 3 | `getPageGroupsForMapping`, `list-projects`, `submitMcpFeedback` |

The compute family is the largest, with six members whose names refer to site metrics, funnels, impact, journeys, page comparison and page group metrics.

The search and recommendation families run nearly in parallel. Mappings, goals and segments each have both a search tool and a recommendation tool, so `searchGoals` is matched by `recommendGoals`, `searchMappings` by `recommendMappings` and `searchSegments` by `recommendSegments`. Page groups break the pattern. The plugin includes `recommendPageGroups`, but no tool in the search family carries page groups in its name. Page groups appear instead in `getPageGroupsForMapping`, whose name ties them to a mapping.

One spelling difference matters when quoting the names exactly. Twenty of the tools are written in camel case, while `list-projects` alone is lowercase with a hyphen.